**My agent adds a reminder every round, so a long session ends up with dozens of old copies in `messages`. Do all of those count as input tokens?**

They don't, provided they are turn-scoped system messages that have been cleared. Set `clear_at: "next_user_message"` on a `role: "system"` message (a Claude Messages API beta that needs the `mid-conversation-system-clear-at-2026-08-21` header), and its text renders, meaning the model receives it, only until a user message comes later in the array. From then on it is cleared.

Token accounting tracks what renders. A cleared message contributes zero input tokens to the usage reported in the response, and zero when you run a token count on the request. Only reminders positioned after the last user message still render.